**The same sorting rules, sent with every question**

Residents ask a municipal recycling app which bin an item belongs in. Each short question travels to Claude behind many pages of sorting rules that never change between calls, and the C# developer wants that repeated text to be reused.

Prompt caching fits here: a marked part of the prompt is stored so that later requests can read it from the cache. In the Claude C# SDK, a long system prompt is marked by placing it in a `TextBlockParam` and setting that block's `CacheControl`.

```csharp
System = new List<TextBlockParam> {
    new() {
        Text = longSystemPrompt,
        CacheControl = new CacheControlEphemeral(),
    },
},
```

The value has to be a concrete `List<TextBlockParam>`, since array literals won't convert. Afterwards, `response.Usage.CacheCreationInputTokens` and `response.Usage.CacheReadInputTokens` show whether the cache is being hit.